# How to send Anthropic a copyright infringement notice about a Claude user

Use these steps when you own a copyright, or act for its owner, and believe a person using Claude is infringing it.

**1. Pick a channel.** Anthropic accepts notices through an online form or by mail. The form is linked from the Anthropic Privacy Center article titled "I think a user is infringing my copyright. How do I report it?"

**2. Assemble the required content.** A written claim must contain all six of these items:

- the signature of the person authorized to act on behalf of the owner of the copyright interest
- a description of the copyrighted work you allege was infringed
- a description of where on the platform the allegedly infringing material is located
- your contact information
- your statement of a good-faith belief that the disputed use is not authorized by the copyright owner, its agent, or the law
- your statement, under penalty of perjury, that the notice is accurate and that you are the owner or are authorized to act for the owner

**3. Sign it.** Either a physical signature or an electronic one meets the requirement. What matters is whose signature it is: the signer has to be authorized to act on the copyright owner's behalf.

**4. Address the envelope, if you are mailing it.** Include the private mailbox line and the attention line:

```
Anthropic PBC
548 Market Street
PMB 90375
San Francisco, CA 94104-5401
Attn: Legal / Copyright Agent
```

The phone number listed alongside this address is (415) 326-6303. The two stated ways of submitting a notice remain the form and the mail.